**Mounting a public GitHub repository with no token from C#**

A developer who wants a Managed Agents session to mount a public GitHub repository does not have to supply an `authorization_token`. The Anthropic C# SDK began supporting this on 2026-09-10, in release 12.47.0, and the change covered repositories that are public. That release brought a second Managed Agents feature as well, a tool permission option known as auto mode.